Infrastructure sized for the amount of work humans produce will not scale to the volume of diffs (code changes) that AI agents are going to generate. That prediction concerns Uber, which had spent the last 10 years building its infrastructure around human volume. It came from Uber CTO Praveen Neppalli Naga, speaking with the creator of Claude Code on the claude.com series Office Hours with Boris Cherny.